**Ticket: rebrand the customer portal's sign-in app**

*Request.* Marketing wants a new name and logo on our live Sign in with Claude app (beta). The homepage stays at `https://www.example.com`. Our redirect URI is on an authentication vendor's domain.

*Notes from engineering.*

**What the change triggers.** A new name or logo saves at once and returns a live app to review. People can usually still sign in meanwhile, but they see the homepage's hostname in place of the name and logo. If Anthropic declines the change, or hasn't approved it after 14 days, only test users can sign in.

**What has to be proven.** A proven domain is one that we have verified with a DNS TXT record. Sending a change for review requires the homepage on such a domain. That requirement is lifted only when the change does nothing but remove the homepage or the logo, which doesn't describe a rebrand.

**The vendor's domain.** Someone asked whether we proved it at launch. We didn't have to: publishing asks for proof of the homepage's domain alone, and a redirect URI may be on another domain.

**Two facts to confirm with the Console admin before scheduling:**

- *Does Anthropic invoice our organization?* If so, changes need no review, just as an app in such an organization is live as soon as it's published. We would not have to plan around a review period.
- *Is our default workspace in the EU?* If so, the Claude Console can't send this change for review, and the same is true of a new app. The route is Anthropic support.

*Status.* Waiting on those two answers.